**Fetching a ticket session join token in Zoom Events**

A ticket session join token is retrieved from the Zoom Events API with two identifiers, the Event ID and the Session ID. They go into the path of a GET request that ends in `join_token`, under the base URL `https://api.zoom.us/v2`. In the Events endpoint inventory of the Zoom plugin for Claude, this call carries the operation ID `getSessionJoinToken`.

```
GET https://api.zoom.us/v2/zoom_events/events/{eventId}/sessions/{sessionId}/join_token
```